**Q: Our team is pinned to a Claude Code version older than v2.1.299. My mod's `agent.spawn` hook is meant to block subagents from resuming, but it never triggers. Workaround?**

That is expected on your version. Before v2.1.299, the `agent.spawn` hook didn't run when a subagent resumed; the event for a resumed run requires v2.1.299 or later. On the older versions, intercept the request instead: match the `SendMessage` tool in a `tool.call` hook and refuse the calls that resume a subagent there.

After you upgrade to v2.1.299 or later, you can handle this in `agent.spawn`. Resumed runs carry `e.resume` set to `{ agentId }`, and returning `{ deny: reason }` keeps the run from starting.